Routines in the Code tab of Claude Desktop changed how they were counted in v1.14271.0, released on 2026-06-18. Before that release, routines drew on a separate daily included-run limit. From v1.14271.0 they counted against the user's regular usage limits instead. The same change removed the included-runs indicator from the app.